`AskUserQuestion` is a tool that shows the user a clickable picker in which each option has a description naming its tradeoff. The QuickDesign skill, part of the quickdesign plugin in the anthropics/claude-plugins-community repository, has confirmation rules that exclude one simple kind of question from it. When a question is yes or no and involves no meaningful tradeoff, the rules tell Claude to "just ask" in plain text and make no tool call.